Marco writes backend services and spends his whole day in a terminal. He wants to add a bundle of skills and commands to his coding sessions, and he would prefer to do it without opening a browser. Claude Code covers this: it lets him install and manage plugins from the command line. A plugin packages skills, MCP connectors, commands and agents so they can be added as one unit, and "Install plugins" in the Claude Code docs gives the procedure.

Two details matter for him. A plugin's agents and hooks can run commands on his computer when Claude Code runs there, and a mod, which is code that runs inside Claude Code, can change what it does and shows. Claude Code's own marketplaces also have an auto-update setting separate from the automatic updates that plugins on his Claude account receive.